The `modernize-brief` command of the code-modernization plugin has a staleness rule for the case where `MODERNIZATION_BRIEF.md` already exists. If any input file is newer than the brief, regenerating the brief is justified. If the brief is newer than every input and the user re-ran the command anyway, Claude is instructed to ask what changed. The timestamps of the inputs are noted in the brief's header.